**Where does an MCP client announce sampling support? I assumed stating it once per connection was enough.**

Once is not enough in Model Context Protocol (MCP) version `2026-07-28`. A client that supports sampling, meaning it fulfills servers' requests for language model generations, MUST declare the `sampling` capability on each request, inside `_meta.io.modelcontextprotocol/clientCapabilities`. Basic sampling is an empty object:

```json
{
  "_meta": {
    "io.modelcontextprotocol/clientCapabilities": {
      "sampling": {}
    }
  }
}
```

Sampling is deprecated as of this protocol version. New implementations SHOULD NOT adopt it, and existing ones SHOULD migrate to direct integration with LLM provider APIs.